Advolve's advertising system, which uses Claude to orchestrate digital customer acquisition, achieves a 90% reduction in operational work time and a 15% increase in customer return on ad spend (ROAS), according to Anthropic's guide "Building effective AI agents." The guide also says the platform reached "human-level ROAS when managing multi-million dollar budgets in under 30 days" for major enterprise clients managing ad budgets exceeding $100M.